To test its chat window offline, a genealogy research app replays recorded streams. The developer now needs a fixture for the moment when the API condenses a long family-history conversation, and her first draft spreads the summary over twenty small fragments, the way ordinary text arrives.

That draft misrepresents threshold compaction, a Messages API beta (`compact-2026-01-12`) that summarizes older context once input tokens reach a set trigger. The summary comes in a `compaction` block, which streams as three events:

1. `content_block_start`, whose block type is `compaction`.
2. One `content_block_delta`, whose delta type is `compaction_delta` and which carries the complete summary.
3. `content_block_stop`.

Text blocks stream gradually through `text_delta` fragments, but the summary has no intermediate streaming. A realistic fixture therefore puts the entire summary into a single delta between the start and stop events.